After each infrastructure cleanup, an operations manager at a retail chain types up by hand which identity provider was retired from the Claude API organization, when, and by whom. The response of the beta Archive Federation Issuer endpoint, `POST /v1/organizations/federation_issuers/{federation_issuer_id}/archive`, already carries that information. A successful (200) response describes the federation issuer, a registered external OIDC identity provider, with `type` set to `"federation_issuer"`. It identifies the issuer through `id`, `name` and `issuer_url`. Timestamps and actors come as `archived_at`, `archived_by_actor_id`, `created_at`, `created_by_actor_id`, `updated_at` and `updated_by_actor_id`. It also includes `check_jti`, `max_jwt_lifetime_seconds`, `jwks`, `jwks_polling_disabled_at` and `poll_status`. His team's script, which authenticates with an `org:admin` OAuth access token, can save this JSON in place of the handwritten note.